**Decision guide: is your tool already set up in Enterprise Search?**

The Enterprise Search plugin in the anthropics/knowledge-work-plugins repository sorts tools into categories. For each category, its CONNECTORS.md file names "included servers" and "other options." The plugin's `.mcp.json` file pre-configures specific MCP servers. According to CONNECTORS.md, plugins are tool-agnostic, describing workflows by category instead of by product, and any MCP server in a category works. The cases below cover five of the categories.

**If your company uses Microsoft 365:** it is the included server in three categories. These are email (`~~email`), cloud storage (`~~cloud storage`) and office suite (`~~office suite`).

**If your files are in Dropbox:** Dropbox is listed as the other option for cloud storage, not as an included server.

**If you work in Google Workspace:** it appears as the other option for the office suite category.

**If your email is not on Microsoft 365:** no other options are listed for `~~email`. The general rule still applies, so any MCP server in the email category works.

**If you keep a knowledge base:** Notion and Guru are the included servers for `~~knowledge base`. Confluence and Slite are listed as other options.

**If you want to connect a CRM:** nothing is set up in advance. The `~~CRM` category is marked "not pre-configured," and Salesforce and HubSpot are the options listed for it.

The plugin's README says that any combination of sources can be connected, and that answers become more complete as more sources are connected.